A mobile developer has Claude Code writing changes in a repeating cycle and asks herself whether the agent that wrote the code should also be the one to approve it.

The Claude Code team recommends using a second agent for code reviews in loops. Its reasoning is that a reviewer with fresh context is less biased and is not influenced by the main agent's reasoning. As the team puts it, "Loops that write code need loops that check it."

She has two options that the team names. One is the `/code-review` skill built into Claude Code. The other is Code Review for GitHub. Either gives her a review step for the code her loop produces, and the team lists this among its practices for maintaining code quality in loops.